**`analysis_results` when absent or partial**

`analysis_results` is an optional field on each row of a variant manifest, the list of design variants that `trade-study-report` consumes in the claude-for-manufacturing plugin. The variant manifest contract sets the skill's behavior when the field is incomplete. If it is absent on every row, `trade-study-report` scores on judgment and marks the study judgment-based. If only some rows have results, the skill reports the gap per option and never imputes a score.

```yaml
analysis_results: null
```